**Giving a Managed Agents session a GitHub repo (Ruby)**

To make the code at `https://github.com/org/repo` available at `/workspace/repo` during a Claude Managed Agents session, describe the repository as a session resource. Three values define it: the address, the mount location and a GitHub token. The hash goes into the `resources:` array when the Ruby SDK calls `client.beta.sessions.create`, and its type is `"github_repository"`.

```ruby
repo = {
  type: "github_repository",
  url: "https://github.com/org/repo",
  mount_path: "/workspace/repo",
  authorization_token: "ghp_your_github_token"
}
```